**Removed the connector after my sign-up test. Enough?**

**Answer:** That's one of three cleanup actions. A test of sign-up from your connector, where Claude's dialog box offers **Continue with Claude** (part of the signing in with Claude beta), also creates a new account in your product and leaves the browser logged in. After removing the connector from Claude, delete the account that the test created in your product, and log out.

The last two actions also restore the conditions that a new-user test needs: no account in your product under that Claude account's email address, and a browser that isn't logged in.